**`completed` and `failed` on ordinary tool results**

The `status` values `completed` and `failed` aren't reserved for async calls in the Claude API. The first `tool_result` of any tool that the application runs can carry either value. A call answered this way ends immediately, so it doesn't need the wait tool, the `wait_20261101` entry that lets Claude wait for slow results. This first result both answers and closes its call:

```json
{
  "type": "tool_result",
  "tool_use_id": "toolu_01",
  "content": "228 passed",
  "status": "completed"
}
```